**Q: Claude needs today's date to answer scheduling questions, so I can't just drop it. Do I have to give up prompt caching?**

No. There are three fixes for dynamic content in a Claude prompt prefix, and only one of them is deletion.

1. **Move it** after the last `cache_control` breakpoint. The cache key covers the bytes up to each breakpoint, so content placed later doesn't disturb it. This fits your date: take it out of the system prompt and send it late in `messages`.
2. **Make it deterministic** when the data is stable and only the rendering varies, for example with `json.dumps(d, sort_keys=True)` in Python.
3. **Delete it** when it isn't load-bearing, such as a request ID that the task never uses.